An automated test for a résumé-coaching platform sends Claude a request charged to a staffing firm, then tries to assert on a response field naming the payer. The author can't find such a field and suspects a missing option.

Nothing is missing. With Linked billing, the Claude Platform OAuth beta that charges Claude API requests to a customer's organization, a billed request that succeeds returns a normal response, with no statement of who paid. The bill is verified in the Claude Console.

With a test customer, a second Claude organization of your own, a member with the Admin or Billing role opens its Linked platforms page, where your app's spend this month shows within about a minute. Your own User profiles page counts the request in **Requests** and **Tokens** but leaves it out of **Your spend**. The test customer pays real money for these requests.